CMEK, or customer-managed encryption keys, makes a permanent link between a workspace on Claude Platform on AWS and an AWS KMS key from your own account. After the key is attached, the action can't be undone. The workspace can't have the key removed, and no other key can take its place. The key also has to keep existing, because Anthropic can't recover the data it protects if the key is deleted.